**Q: I've built plenty of OAuth integrations, but what do the actual MCP messages look like when a tool call hits a service the user hasn't authorized yet?**

The Model Context Protocol 2026-07-28 specification gives a non-normative example. The client sends `tools/call`. The server, lacking third-party authorization for this user, replies with an `InputRequiredResult`. That result holds an `elicitation/create` request with `mode: "url"` and `url: "https://mcp.example.com/connect?..."`, together with a `requestState` encoding information about the original request and the user.

The user consents to opening the URL, finishes authorizing in the browser, and retries the original request. The client sends `tools/call` again, this time with the `ElicitResults` and the `requestState`. The server retrieves the token bound to that user's identity and calls the third-party API.